Showing another participant's shared screen takes a different path from showing that participant's camera in the Zoom Video SDK for Windows. Video is subscribed through the user object, but the equivalent share call, `user->GetShareCanvas()->subscribeWithView(...)`, does not work for a remote share. According to the singleton hierarchy guide in the Zoom plugin of Anthropic's knowledge-work-plugins repository, the working route starts in the `onUserShareStatusChanged` callback, with the object it delivers: `IZoomVideoSDKShareAction`.